A trip-planning assistant starts with short clarifying questions and later writes long day-by-day itineraries, so its developer wants a higher output limit from the midpoint of the conversation onward. The app uses the SDK helper for message threads, a Claude API beta (header `message-threads-2026-08-12`) that keeps the conversation on the server and sends only new messages.

The helper lets you change fields for later turns with `thread.update(...)`. The other forms are `thread.Update(p => p with { ... })` in C#, `thread.update(b -> ...)` in Java and `$thread->update([...])` in PHP. Go assigns the field directly, as in `thread.Params.MaxTokens = ...`. An update sends nothing by itself, and it applies to every later turn, so the planner makes the change once. After the thread has a response, an update can't be used to change `system`, `tools` or a fixed field.